Why a process exists and what it accomplishes goes under the heading Purpose, while what it includes and excludes goes under Scope. The flow of the process, drawn as an ASCII flowchart or written out as a step-by-step description, goes under Process Flow. These headings come from the standard operating procedure (SOP) template of `/process-doc`, a skill in the Operations plugin in Anthropic's anthropics/knowledge-work-plugins repository.